**Removing a Message Batch**

To remove a batch of Message creation requests from the Claude API, a developer sends a `DELETE` request to the path of that one Message Batch, with its identifier filled in for `{message_batch_id}`:

```
DELETE /v1/messages/batches/{message_batch_id}
```

Deletion is a separate operation from cancellation, which has its own endpoint at `POST /v1/messages/batches/{message_batch_id}/cancel`. The endpoint that performs the removal is called Delete a Message Batch.